**Boolean and numeric fields in plugin settings**

The `plugin-settings` skill in Anthropic's plugin-dev toolkit reads boolean and numeric fields from a Claude Code plugin's extracted YAML frontmatter using only `grep` and one `sed`. It leaves out the quote-stripping step that it applies to string fields. A boolean is then compared as a string, and a number is compared numerically.

```bash
ENABLED=$(echo "$FRONTMATTER" | grep '^enabled:' | sed 's/enabled: *//')
# Compare: if [[ "$ENABLED" == "true" ]]; then

MAX=$(echo "$FRONTMATTER" | grep '^max_value:' | sed 's/max_value: *//')
# Use: if [[ $MAX -gt 100 ]]; then
```